Moving from a one-question script to a multi-turn conversation with Claude, writing a system prompt, and working with stop reasons are separate tasks that share one home. All three count as core patterns of the Messages API on Claude Platform. A developer who needs to learn any of them should open "Using the Messages API", the guide that covers them together with further core patterns.